Greta and her brother are opening a bakery through their new GmbH and have to tell the local trade office that the business is starting. They want the form filled in and then sent off for signing.

The Legistry connector in the Claude marketplace covers these trade filings (Gewerbemeldungen) for GmbH and UG companies. According to its listing, Claude can fill out trade registrations (Gewerbeanmeldungen), re-registrations (Gewerbeummeldungen) and deregistrations (Gewerbeabmeldungen), and send them for signature. The tools include:

```
create_gewerbeanmeldung
create_gewerbeummeldung
create_gewerbeabmeldung
create_gewerbeanmeldung_unterzeichnung_link
```

For the bakery, the registration is the relevant filing, and the last tool's name refers to the signature link for a registration. The listing says Claude asks permission before every change and names sending a signature link as an example, so Greta is asked before the link goes out.